**Q: Syntax for starting a math-proof siege run?**

The siege skill of the math-proof plugin for Claude Code is invoked like this:

```
/math-proof:siege [NAME=value settings] <the problem, stated in full, or the path of a file holding it>
```

Optional settings of the form `NAME=value` come first, followed by either the full problem statement or the path of a file containing it. The skill's argument hint also allows `DIR=run-directory`, which names the directory where the run keeps its files:

```
[NAME=value ...] [DIR=run-directory] <problem statement | problem-file>
```

Without `DIR`, the run directory defaults to `./math-proof-run` under the current directory. A token such as `MAX_ROUNDS=8` at the start counts as a setting, while `n=3` is read as mathematics.